**Q: Where would I put a new state definition in the email-agent demo, and where do its logs end up?**

According to the UI State and Components Specification for the email-agent demo in anthropics/claude-agent-sdk-demos, UI state templates are TypeScript files in `agent/custom_scripts/ui-states/`. A template defines one kind of persistent application data. The specification's examples are `financial-dashboard.ts`, `package-tracker.ts` and `task-board.ts`, and your custom state file goes alongside them. UI state logs live in `agent/custom_scripts/.logs/ui-states/`, in files named `{date}.jsonl`.

```
agent/custom_scripts/ui-states/financial-dashboard.ts
agent/custom_scripts/ui-states/package-tracker.ts
agent/custom_scripts/ui-states/task-board.ts
agent/custom_scripts/.logs/ui-states/{date}.jsonl
```